**New to Cowork here. If my task runs in the cloud and I connected a big project folder, does the whole thing get uploaded?**

No. The folder stays on your computer. When a Cowork task needs one of its files in the cloud, Claude fetches a copy of just that file. Say your connected folder holds hundreds of documents and the task needs a single spreadsheet in the cloud: the spreadsheet is what gets copied, not the folder around it. Claude reaches the file through the Claude Desktop app, so the app has to be open on your computer, and the file has to be in a folder you've connected.